**Restrict to your verified domains**

**Restrict to your verified domains** is a Claude Tag toggle that appears on Enterprise plans when the organization belongs to a parent enterprise organization. It is in the **Access** group on the **Slack** page's **Advanced** tab, and only an Owner can change it. When it's on, a Slack user whose profile email isn't on one of the enterprise's verified domains, which all organizations under the enterprise share, can't link a Claude account to this organization; the sign-in is refused. Warning: turning it on in any one organization also stops Slack users on a verified domain from linking a Claude account to any organization outside the enterprise.